**Pre-launch checklist for a Python service that calls the Claude API**

**Beta strings are exact.** Both features below go through `client.beta.messages.create(...)` in the Anthropic Python SDK, and each needs a flag together with a request parameter.

- [ ] The long-conversation endpoint enables compaction, the server-side summarizing of earlier context (Fable / Mythos 5/5.1/5.2, Opus 4.6+, Sonnet 4.6+). The flag is hyphenated, while the edit type uses an underscore and a date with no separators.

```python
response = client.beta.messages.create(
    betas=["compact-2026-01-12"],
    model="claude-opus-5-6",
    max_tokens=16000,
    messages=messages,
    context_management={"edits": [{"type": "compact_20260112"}]},
)
```

- [ ] The Claude Fable 5.2 endpoint names a fallback, a model that reruns a declined request, as a list of model objects. This endpoint does not use the Batches API, Amazon Bedrock, Vertex AI or Microsoft Foundry, where the parameter does not work. It is also not listed for Claude Platform on AWS.

```python
response = client.beta.messages.create(
    model="claude-fable-5-2",
    max_tokens=16000,
    betas=["server-side-fallback-2026-07-01"],
    fallbacks=[{"model": "claude-opus-4-8"}],
    messages=messages,
)
```

**Unfinished turns are recognized.** The response's `stop_reason` tells the service why generation ended.

- [ ] On `tool_use`, the service executes the tool that Claude requested and continues.
- [ ] On `pause_turn`, which appears in agentic flows, the service treats the work as paused and resumes it.
- [ ] On `max_tokens`, the service does not present the reply as complete. The request's limit was reached, and the fix is a larger `max_tokens` or streaming.
- [ ] `end_turn` is logged as a natural finish and `stop_sequence` as a match on a custom stop sequence, so that neither is counted as truncation.